**Runbook: adding a newly enrolled child organization to a scheduled verification job**

Use this when a parent organization already verifies its children's Access Transparency transparency logs (beta; Access Transparency is available to eligible customers) and another child joins. A transparency log is a signed, append-only record of Access Transparency events. The job is assumed to use `axt-verify`, Anthropic's open-source verifier (https://github.com/anthropics/axt-verify).

1. **Confirm enrollment.** The parent-organization key reads the logs of enrolled children only.
2. **Keep the existing key.** No new API key is needed for the child. `axt-verify` exits with status `2` if `ANTHROPIC_COMPLIANCE_ACCESS_KEY` is not set, so make sure the new job has it.
3. **Add a run instead of extending one.** The new child's events go into a log of its own, with its own origin (the fixed string `axt.anthropic.com/<organization UUID>`). It gets a separate verification, with its UUID as `--org`.
4. **Give the run a new `--state` file.** The saved checkpoint, which is the signed statement that later runs check the log against, is specific to one child. Sharing a key does not mean sharing state. A state file that belongs to another origin makes `axt-verify` exit with status `2`.
5. **Interpret early failures.** Exit status `3` with `404` responses is expected until Anthropic records the child's first Access Transparency event, because that event creates the log. Escalate if the `404` responses last more than a few days after the Activity Feed first shows such an event for that organization.